A script that looks for a workspace ID in the details of an Anthropic API key will not find it at the top level of the example response. The ID is nested in the object `{"type": "workspace", "workspace_id": "wrkspc_01AbCdEfGhJkLmNpQrStUvWx"}`. The field holding that object is `scope`, part of the `APIKey` that the Admin API's Retrieve API Key endpoint, `GET /v1/organizations/api_keys/{api_key_id}`, returns to callers using an Admin API key.